Every night, a script at a solar-panel quoting startup downloads the signed statement of how many entries its Access Transparency log holds. The developer now wants evidence that tonight's larger log still contains everything Monday's statement covered. Comparing the two counts only shows growth.

That signed statement is a checkpoint, and the evidence is a consistency proof. The transparency log, a beta part of Access Transparency available to eligible customers, serves it through the Compliance API:

`GET /v1/compliance/transparency_log/consistency?from={size}`

The developer sets `from`, a required integer, to the tree size of Monday's checkpoint. The proof shows that the latest log extends that earlier checkpoint. A `from` below 1, or above the latest checkpoint's tree size, gets a `400`. The endpoint also accepts `organization_id`, an optional string.